Reading tokens from cache for $0.50 per million, a tenth of the $5 base input price, is the saving that prompt caching offers on Claude Opus 4.6. Writing to the cache costs more than ordinary input. The 1-hour write is billed at $10 per million tokens and the 5-minute write at $6.25 per million tokens. Other Claude models have their own prompt caching rates.